An agent on the Claude API can pile up two kinds of stale content: thinking blocks from earlier assistant turns and results from old tool calls. A single request can clear both through context editing, a beta feature that needs the `context-management-2025-06-27` header. The one ordering rule is that the strategy for thinking goes ahead of the strategy for tool results. Concretely, put the `clear_thinking_20251015` entry in the first position of `context_management.edits`, and place the `clear_tool_uses_20250919` entry after it.